**Decision guide: who hosts the agent, and how long does the container live?**

*First question: must the agent loop run on your infrastructure?*

If it does not, consider Managed Agents. Anthropic hosts the agent loop, and your application sends events and receives streamed results, through the client SDKs or through the REST API. Choosing Managed Agents leaves one more choice, which is where tools execute. They run either in a cloud sandbox that Anthropic manages or in a self-hosted sandbox on your own infrastructure. A team that wants tool execution on its own machines can still leave the loop to Anthropic.

If the loop must run with you, host the Claude Agent SDK. The SDK launches and supervises a `claude` CLI subprocess, which holds a shell, a working directory, and session files on disk. Plan resource allocation, session persistence, and scaling across tenants around agents that are long-lived processes attached to local state.

*Second question, for Agent SDK hosting: how long does a container live compared with the sessions it serves?*

The answer selects the session pattern. When the work is a one-off task, the ephemeral pattern is the best fit: one container is created per user task and destroyed when that task completes. The user can still interact with the AI while the task runs. Typical workloads are bug investigation and fix, invoice and receipt extraction, document translation, and media transformation.

*Third question: where does the container run?*

Anthropic's hosting cookbook, in the `anthropics/claude-cookbooks` repository on GitHub, provides deployable code for three targets: local Docker, Modal, and Kubernetes.